The proxy behind the `.proxied` auth mode of Claude for Foundation Models (a beta Swift package for using Claude through Apple's Foundation Models framework) is a relay on your own back end. It receives standard Messages API requests from the app. To each one it attaches a credential, either a Workload Identity Federation access token or a Developer API key, in the form `Authorization: Bearer <credential>`. It then forwards the request to `https://api.anthropic.com`.